**Questions and Answers on the Adobe Journey Optimizer Plugin for Claude**

*Where is the plugin listed, and what is it for?*
It is listed in the Claude marketplace on claude.com under the name Adobe Journey Optimizer, which the listing shortens to AJO. From within Claude, users can troubleshoot, inspect and summarize their AJO campaigns, journeys, channel configurations and offers.

*What form do the results take?*
The listing says that the plugin can "Turn AJO's retrieve APIs into plain-language answers". By its account, a user gets those answers without having to parse JSON and without jumping from one product screen to another.

*How many tools does the listing name?*
Seven are named. In the listing's order, they are:

1. `ajo_list_sandboxes`
2. `ajo_list_campaigns`
3. `ajo_get_campaign`
4. `ajo_list_journeys`
5. `ajo_get_journey`
6. `ajo_list_channel_configurations`
7. `ajo_get_loyalty_challenges`

*What pattern do the tool names follow?*
Every name begins with the prefix `ajo_`, followed by a verb and a subject. Four of the tools use the verb "list", and their subjects are sandboxes, campaigns, journeys and channel configurations. The other three use "get", and their subjects are a campaign, a journey and loyalty challenges.

*What serves these tools, and at what stage is it?*
The tools come from the AJO MCP server. The Claude marketplace listing for Adobe Journey Optimizer marks that server as being in beta, so the status applies to the server behind all seven tools.